Building up a candidate's record from Claude can involve creating it with `create_candidate`, filling in history with `add_candidate_education` and `add_candidate_experience`, and attaching the person to a job with `add_candidate_to_job`. Reading the record back uses `get_candidate`, `list_candidate_educations`, `list_candidate_experiences` and `list_candidate_tags`. All eight tools belong to the Manatal plugin in the Claude marketplace.